A developer building a live recipe assistant streams Claude's answer into a chat bubble. When a model declines midway, her home-made retry opens a second connection, and the UI draws two separate replies. She wants one continuous stream.

The client-side refusal fallback middleware in the Claude SDKs (beta; Python, TypeScript, C#, Go, Java, PHP and Ruby) retries a refused request on models that you list. For a streaming Create a Message call through the beta namespace, it adds the fallback model's events to the stream that is already open. Her rendering code receives a single `message_start`. Each handover from one model to the next shows up as a `fallback` block, and `usage.iterations` arrives in the final `message_delta`. She registers the middleware on the client with her fallback list, removes the second connection, and keeps reading the same stream until it ends.